**Whole-clause replacement in vendor-agreement-review**

The `vendor-agreement-review` skill in Anthropic's claude-for-legal repository permits Claude to replace an entire clause in one case only: when the counterparty's version is so far from the team's position that surgical edits would be harder to read than a fresh draft. When that happens, the transmittal (the note that goes out with the redlines) has to disclose it. The skill's sample wording is: "We've replaced §8.2 rather than marking it up because the changes were extensive. Happy to walk you through the delta."